**`helm upgrade` for a Claude Enterprise MCP tunnel**

`helm upgrade` applies a change to a Claude Enterprise MCP tunnel that was installed with Helm. Make the edits in `values.yaml`, then run the upgrade with the chart version and the chart digest that you recorded, which fill the two placeholders in the chart reference. The command shows the default name `mcp-tunnel`, which an install with another name replaces.

```bash
helm upgrade mcp-tunnel \
  oci://us-docker.pkg.dev/anthropic-public-registry/charts/tunnel:<chart-version>@<chart-digest> \
  -n mcp-tunnel \
  -f values.yaml
```